**Worked example: tracing `getMeetingWithRetry`**

Two recommendations in the Zoom plugin's "Meeting Details with Event Subscription" guide meet in one function. The guide, part of the partner-built Zoom plugin for Claude, advises fetching meeting details from the REST API first, so that the integration has context before webhook events arrive. It also advises retry logic, because REST calls may fail transiently. Its sample wraps `getMeetingDetails`, the helper that requests a meeting from Zoom's API:

```javascript
async function getMeetingWithRetry(meetingId, maxRetries = 3) {
  for (let attempt = 1; attempt <= maxRetries; attempt++) {
    try {
      return await getMeetingDetails(meetingId);
    } catch (error) {
      if (error.response?.status === 429) {
        // Rate limited - wait and retry
        const retryAfter = error.response.headers['retry-after'] || 1;
        await new Promise(r => setTimeout(r, retryAfter * 1000));
        continue;
      }
      if (error.response?.status === 401 && attempt < maxRetries) {
        // Token expired - refresh and retry
        await refreshAccessToken();
        continue;
      }
      throw error;
    }
  }
}
```

Suppose the function is called with the default `maxRetries` of 3.

On attempt 1, the call returns HTTP 429, the rate-limit status, with no `retry-after` header. The fallback value of 1 applies, so the function sleeps for one second. Had the header been present, its value would have set the number of seconds.

Attempt 2 fails with HTTP 401. Since 2 is below 3, the function calls `refreshAccessToken()` and loops again.

On attempt 3 the call succeeds, and the details are returned. A 401 at this point would not trigger a refresh, because 3 is not below 3, and the error would be thrown. Any status other than 429 or 401 is rethrown at once, on whichever attempt it occurs.